Drafting next quarter's spending, a director of product security is tempted to put most of the money into running more automated scans. Anthropic's guide "Using LLMs to secure source code" (May 27, 2026), about finding and fixing vulnerabilities with Claude Opus, advises otherwise. It warns that a first scan will surface more findings than expected and that most will require verification, meaning confirming they are exploitable, and triage, meaning deduplicating and ranking them. Its advice is: "Budget for the pipeline after the scan before you budget for more scanning." This follows the guide's main takeaway that discovery is now straightforward to parallelize, while the bottleneck has shifted to verification, triage and patching.